`claude doctor`, run in a terminal before signing in, shows whether the `env` block of the Claude for Government managed settings reached the Claude Code command-line tool (early access in Claude for Government). The `env` block is the set of environment variables inside those settings.

```
claude doctor
```

On the standard installer or an npm install, the expected report is auto-updates disabled by `CLAUDE_CODE_DISABLE_NONESSENTIAL_TRAFFIC`. Homebrew, WinGet, and Linux package installs differ: they report updates as managed by the package manager instead.